# A tide-forecast tool that stopped compiling after an update

A volunteer looks after a tide-forecast tool for a sailing club. It is written in Rust and asks Claude to phrase each day's conditions in plain language. After she moved the `anthropic` crate up by one minor version, a call that used to build no longer did, and she suspected her own setup.

That outcome is possible with the Anthropic Rust SDK, Anthropic's library for the Claude API. The SDK is in beta, and minor releases before version 1.0 can include breaking changes. A minor version bump may therefore need edits to calling code.

Her toolchain deserves a check too. The SDK requires Rust 1.94.1 or later, and Anthropic's Rust code samples are written for the latest stable Rust version.